Before moving a Claude API prompt to Claude 4.6, a later model or Claude Mythos Preview, check whether it supplies the opening text of the `Assistant` turn, for example a partial XML tag for Claude to continue. None of those models supports that pattern. The unsupported technique is prefilling, and its replacements are system prompt instructions or, on models that support the feature, structured outputs.